**I heard token counting was dropped for Claude Fable 5.2 on Amazon Bedrock. True?**

That overstates it. Token counting for Claude Fable 5.2 and Claude Mythos 5.2 on Amazon Bedrock is unconfirmed, meaning it has not been verified as working or as failing. It isn't marked as unsupported.

The opposite assumption is also unjustified. Token counting is GA on Bedrock for Claude in general, but that platform-wide status doesn't settle what these two models support, since Bedrock serves them only on the `bedrock-runtime` endpoint. Treat the question as open for Fable 5.2 and Mythos 5.2 on Bedrock rather than assuming either answer.